**`x-mcp-header`: optional for servers, required for clients**

`x-mcp-header` is a JSON Schema extension that marks a tool parameter to be mirrored into an `Mcp-Param-{Name}` HTTP header on `tools/call` requests. It is defined in SEP-2243, a Model Context Protocol (MCP) proposal for the Streamable HTTP transport, created 2026-02-04 and now Final. Servers are free to use it or not, and existing tools without the property continue to work unchanged. Clients have a stricter duty: any client implementing the MCP version that includes this specification MUST support the feature.